`mcpdod.sock` is the IPC (inter-process communication) socket of `mcpdod`, the background daemon that keeps connections open for the `mcpdo` command in MCP Inspector v2. It is a Unix socket with mode `0600`, located in the daemon directory (default `~/.mcp-inspector`), and it exists only on macOS and Linux. A socket path longer than the platform's limit, about 104 bytes on macOS and 108 on Linux, is refused up front with an error that names the variable to shorten.